**Where it applies** controls which Slack places receive a Claude Tag bundle, a named set of connectors and other access. The switch in the **Slack** row applies the bundle in every workspace and channel, and a workspace row's switch applies it in that workspace. **Add place** adds a channel, chosen under **Where**. The admin then clicks **Save changes**. Until a row is turned on or a place is added, the bundle applies nowhere. An existing bundle can also be added from a place's page, opened from the **Channels** tab: click **Add** under **Claude's access** and select **Bundle**.